Version `0.75.4` was the highest React Native release supported by the Zoom Meeting SDK for React Native, according to the docs that were current when the Zoom plugin's React Native skill was written, and Expo was not supported. The skill reporting these limits is `zoom-meeting-sdk-react-native`, which covers the `@zoom/meetingsdk-react-native` package and is published in the partner-built Zoom plugin in the GitHub repository anthropics/knowledge-work-plugins.